Anthropic released Claude Sonnet 5.6 on December 21, 2026, with the description "the best combination of speed and intelligence." Its lifecycle status is Active (latest). The retirement commitment is phrased as a lower bound: the model will be retired not sooner than December 21, 2027, one year after its release. That date marks the earliest possible retirement, not a scheduled shutdown.